While learning how Anthropic's directory works, a freelance data analyst named Tomasz started filling in a plugin submission for an old GitHub repository. He never sent it in. The half-finished entry still sits among his real submissions, and he keeps opening it by mistake.

An entry that has not been submitted is a draft, and the developer portal has a control for removing one. Tomasz opens claude.ai/directory/manage, picks the plugin from **Submissions**, and selects **Delete draft** on its page. The draft then leaves his list.

This control applies only to drafts that were never submitted. A submission that is in review and was never published shows **Withdraw submission** instead, and a plugin that is live in the directory is removed with **Delist plugin**.